To help financial firms move faster at serving clients, analyzing markets, and managing risk, Anthropic bundles several things together: implementation support, plugins for financial data, and Claude's apps and models. The intended customers are fintech firms, insurers, banks, and asset and wealth managers. Anthropic calls this combined package Claude for Financial Services.